# Postmortem: cleanup after finished async calls broke an agent twice

**Background.** An agent on the Claude Messages API ran a custom `run_backtest` tool as an async tool. Its history held a running result (a `tool_result` with `status: "running"`) and a late result that followed it and ended the call. A cleanup routine assumed that a finished call put no more constraints on later requests.

**First failure.** The routine deleted the `run_backtest` definition from the request, and the API returned a 400 error containing `only when the call's tool is a custom tool that the request defines`. The team was puzzled, since the request sent no new tool result. The error's path pointed to the old running result: a call with a running result needs its tool defined as a custom tool for as long as that result is in `messages`. Deleting the late result changed nothing, because the running result depends on the definition too. The team restored the definition and now sends it in every later request.

**Second failure.** The routine then set the `compaction` parameter, which belongs to compaction on demand, and received `` `compaction` cannot be used with a running or late `tool_result` ``. That restriction also continues after every call has ended. The team removed the parameter.

**Shortening the history.** This conversation contained no `compaction` block returned by compaction on demand, so the team adopted compaction at a token threshold, a `context_management` edit that works with async tools. Had such a block been in `messages`, the API would have rejected threshold compaction, and the route back to the `compaction` parameter would have been to turn the async calls into ordinary calls with one final result each.

**Action item.** The routine now checks whether running or late results remain in `messages`, not whether calls are still in progress.